**Our MCP server runs on an internal network and its name resolves to a private address. It's already in `mcp.allowed_hostnames`. Does self-hosted Claude Managed Agents need anything else?**

Yes, list the hostname in `mcp.private_hostnames` too. That setting picks out which of the hosts in `mcp.allowed_hostnames` may resolve to a private address, and it has no default. Its entries are drawn from the allowed list, so keep the host in both places.

You can't pass `mcp.private_hostnames` as an environment variable, because it is a file-only setting. Put it in the server's YAML settings: `compose.config.yaml` for Docker Compose, or the `server.config` value of the server Helm chart for Kubernetes. Restart your servers after the edit and confirm that they came up.